**HubSpot connector in Claude.ai**

The HubSpot connector links Claude.ai to HubSpot, a CRM (customer relationship management) system. A user turns it on by opening Settings > Capabilities, finding the HubSpot connector and enabling it. After the connection is made, Claude can read sales data and pull metrics on demand. The user does not have to export files from HubSpot or copy figures into the conversation by hand.